**Five nesting mistakes in ASM files and the script that looks for them**

Allotrope Simple Model (ASM) output can go wrong structurally in several ways. Liquid handler data may be recorded as separate transfer types rather than paired records. Vendor fields may lack their `custom information document`. The `device control aggregate document` wrapper or the `sample document` wrapper may be absent. Fields may also be incorrectly flattened onto measurements instead of being nested. According to the Field Classification Guide of the instrument-data-to-allotrope skill, part of the bio-research plugin in anthropics/knowledge-work-plugins, all five problems are checked by the skill's validator, `validate_asm.py`.